**Q: The S&P Global IB/M&A tear sheet displays three fiscal years of financials, but I gather Claude pulls four. Correct?**

Correct. The IB/M&A reference in S&P Global's tear-sheet skill (GitHub repository anthropics/financial-services) tells Claude to pull 4 fiscal years of financials and display only 3. The earliest year is used for one thing: computing year-over-year (YoY) growth, so that the first displayed year has a growth figure. Segment data follows the same logic on a smaller scale. Claude requests revenue by segment for the last 2 fiscal years, because two years are needed to compute YoY growth for the segment breakdown.